**Q: Users of my app often fire off two or three short messages before the bot answers. Must I glue them into one string before calling the Claude Messages API?**

A: Merging them yourself is optional. The Claude Messages API accepts consecutive messages that share a role and combines them into a single turn. With the Anthropic Python SDK, this request is valid:

```python
import anthropic

client = anthropic.Anthropic()
response = client.messages.create(
    model="claude-opus-5-6",
    max_tokens=1024,
    messages=[
        {"role": "user", "content": "I need a pasta recipe."},
        {"role": "user", "content": "No mushrooms, please."},
    ],
)
```

Both entries count as one user turn, so you don't need a placeholder assistant message between them. One ordering rule still applies to the array: its first message must have the role `user`.